BlueConic MCP, the software behind the BlueConic plugin in the Claude marketplace, runs locally. At startup it loads the OpenAPI specification of the user's BlueConic tenant. It then exposes BlueConic's read-only GET endpoints as MCP tools, and Claude uses those tools to explore the tenant's data in the BlueConic CDP. The endpoints it exposes are the GET ones, which read data.